You can start a shell command as a background job without leaving agent view, the research-preview Claude Code screen that `claude agents` opens for dispatching and watching background sessions. The dispatch input normally takes a prompt describing a task for Claude. To have it take a command such as `pytest -x` instead, make `!` the very first character you type. Agent view displays it as a prefix, treats the remaining text as the command, and launches the job on `Enter`.